**Q: Drafting an Update Workspace request for the Claude Admin API, I put `default_inference_geo` at the top level of the body. Is that the right spot, and must I resend the allowed list?**

It belongs one level down. Both inference geo settings, `allowed_inference_geos` (the geos the workspace may use) and `default_inference_geo` (the fallback when a request omits `inference_geo`), go inside the `data_residency` object. That holds for Create Workspace and Update Workspace requests alike.

Resending the allowed list isn't necessary. In an update, a field you leave out keeps its value, so changing only the default looks like this:

```json
{
  "data_residency": {
    "default_inference_geo": "us"
  }
}
```

The new default must be one of the workspace's allowed geos. These settings are not configurable on Claude Models on Google Cloud (Anthropic managed).